**Q: How do I pull a list of users from Zoom with GraphQL, and how do I grab just one person?**

The GraphQL reference in the Zoom plugin, a partner-built plugin in Anthropic's knowledge-work-plugins repository, shows both for the beta Zoom GraphQL API. To list users, call `users(first: 100)`. Each user appears as a `node` inside `edges`, and `pageInfo` returns `hasNextPage` and `endCursor` for paging:

```graphql
query ListUsers {
  users(first: 100) {
    edges {
      node { id firstName lastName email department type status }
    }
    pageInfo { hasNextPage endCursor }
  }
}
```

For one person, use `user(id: $userId)`, with `$userId` declared as type `ID!`. Available fields include `timezone`, `createdAt` and `lastLoginTime`:

```graphql
query GetUser($userId: ID!) {
  user(id: $userId) { id email timezone createdAt lastLoginTime }
}
```